For a meetup talk, a freelance developer demos a bicycle shop assistant that keeps chatting while a slow supplier inventory check runs. One slide summarizes data handling with a single green check mark, because he assumes that a feature eligible for one program is eligible for the others.

The demo uses async tools on the Messages API, where a slow call gets a `tool_result` with `status: "running"` and its outcome follows later. Their data handling needs two separate lines on the slide. For zero data retention (ZDR), async tools are eligible, with restrictions that apply to Covered Models, and a message thread isn't ZDR eligible. For HIPAA, async tools are not eligible.

ZDR eligibility doesn't imply HIPAA eligibility here. The corrected slide reads "ZDR: eligible, with restrictions for Covered Models, not on a message thread" and "HIPAA: not eligible."